Which model reads old parish records best? A genealogy service is comparing eight Claude models with identical Messages API requests and assumes that all of them run at the same setting. They don't, because the requests omit effort, the parameter that controls how many tokens Claude spends, and the fallback differs by model.

| Default | Models |
| --- | --- |
| `medium` | Claude Opus 5.5, Claude Sonnet 5.6, Claude Haiku 5.5 |
| `high` | Claude Fable 5.1, Claude Fable 5, Claude Opus 5, Claude Opus 4.8, Claude Opus 4.7 |

To know which level each run uses, the developer sets `output_config.effort` in every request. The default is also the recommended place to begin on these models, with one exception: coding and agentic work on Claude Opus 4.8 and Claude Opus 4.7 should start at `xhigh`.